A legal assistant at a property management company is handed a signed letter giving a contractor a deadline to fix defective work. He wants to be sure nothing slips once it goes out.

The checklist written by the `/demand-draft` skill in Anthropic's litigation-legal plugin, from the claude-for-legal GitHub repository, covers this in two parts. The skill only drafts, and the user does the sending. Under "Send mechanics", he executes the delivery method (certified, email or both), retains proof of delivery such as a certified receipt, email read-receipt or courier confirmation, and sends copies per the distribution list.

Under "After send", he calendars the compliance deadline, records an escalation plan with a next step and date in case of no response, and calendars a follow-up check-in. That check-in is typically the deadline plus 2 business days. A final item records whether a matter was created in `_log.yaml`.